"Will a small `limit` cut off my report?" asks a developer at a translation marketplace. He wants a full week of token usage and has started sketching a loop to request page after page.

With the SDK or the `ant` CLI, that loop is unnecessary. For the Usage and Cost Analytics API (beta), both tools fetch the remaining pages as the results are read, so `limit` sets only the page size. It doesn't cap the total number of rows. This Python SDK code reads every row, ten per page:

```python
import anthropic

client = anthropic.Anthropic()

rows = client.beta.organization.analytics.usage.list(
    starting_at="2026-09-01T00:00:00Z",
    ending_at="2026-09-08T00:00:00Z",
    time_bucket_width="1d",
    group_by=["model"],
    limit=10,
)

for row in rows:
    print(row.group.model, row.usage.total_tokens)
```

Underneath, each raw response carries four top-level fields: `data`, which holds the rows, plus `has_more`, `next_page` and `data_refreshed_at`.